**Network engineer here. The app team's mail config for self-hosted Claude Managed Agents names an SMTP host but no port. What do I open?**

Open port `587` from the Claude Managed Agents server to the SMTP server. That's the port it uses whenever `mail.port` (`CMA_MAIL__PORT`) is absent, and the server must be able to reach the SMTP server directly on it. The connection uses STARTTLS.

`mail.port` is the single email setting with a built-in value. The others (`mail.host`, `mail.from`, `mail.recipients`, `mail.username`, `mail.password` and `console.url`) have no default. If the team later sets `mail.port`, open that port instead. It can't be `465`, since the server doesn't start with that value.